While debugging a crop-planning agent, a developer prints the variable that should hold the weather service's key and gets a stand-in string. The HTTPS calls to the weather service still authenticate, which seems contradictory.

This is how an environment variable credential in a vault behaves on Claude Managed Agents (beta). A vault stores secrets, and code in the sandbox, where the agent's tools run, receives a placeholder in place of the real value. Managed Agents substitutes the real secret only in outgoing HTTPS requests addressed to hosts that the credential allows.

The design keeps the key out of the model's direct reach, with one exception: a service can send it back. If the weather provider has an endpoint that echoes request headers, its response would contain the real key. These credentials are also unavailable with self-hosted sandboxes.